The team behind a parcel-tracking assistant built on Claude logs lookups by pasting them into the assistant's reply text, so reviewers can't separate what Claude asked for from what the courier system returned. In evals built with `/claude-api build-eval`, the per-case transcript file `traces/<id>_rep<k>.json` keeps these apart.

A tool call is its own turn with `role: "tool_call"`. It carries the tool's `name`, the arguments as a pretty-printed JSON string in `content`, and optionally a `thinking` field with the reasoning that preceded the call. The output follows in a separate `role: "tool_result"` turn whose `content` is a string.

```json
[
  {"role": "tool_call", "name": "track_parcel",
   "content": "{\n  \"parcel_id\": \"A123\"\n}",
   "thinking": "Need the delivery status."},
  {"role": "tool_result", "content": "{\"status\": \"in_transit\"}"}
]
```

Both `content` values are strings with escaped JSON inside, and each tool call in the conversation gets its own entry.